`@anthropic-ai/sdk` 0.121.0 divides two behaviors of the Claude beta tool runner for TypeScript. Releases before it run a turn's tools even when the turn stopped with `max_tokens` while holding a `tool_use` block, with `refusal`, or with `schema_enforcement_failed`. Starting with 0.121.0, the runner also resumes a `pause_turn` stop by itself. Reading `message.stop_reason` after each turn, and leaving the loop on an unsafe value, keeps such tools from running.

```typescript
const message = await messageStream.finalMessage();
if (message.stop_reason === "refusal") break;
```